Whether to attach anything depends on what you want back. To learn which mistaken belief is blocking your grasp of a concept, talking is enough and no upload is needed. To get a workbook that reflects your real figures, supply an export in CSV or XLSX format, such as a hiring pipeline running from applications through 12-month retention. The whole dataset is scanned and the analysis rests on those numbers. Both cases apply to a learning diagnostic run with Claude Opus 5.5.